**TomTom Maps plugin for Claude: how many tools, and what are they called?**

The Claude marketplace listing for the TomTom Maps plugin shows 15 tools, and every name starts with the prefix `tomtom-`. In the order that the listing gives them, they are:

- tomtom-geocode
- tomtom-reverse-geocode
- tomtom-fuzzy-search
- tomtom-poi-search
- tomtom-nearby
- tomtom-poi-categories
- tomtom-area-search
- tomtom-ev-search
- tomtom-search-along-route
- tomtom-routing
- tomtom-reachable-range
- tomtom-ev-routing
- tomtom-traffic
- tomtom-dynamic-map
- tomtom-data-viz

These tools belong to the TomTom Maps MCP Server, which the listing describes as giving access to TomTom's location services, including search, routing, traffic and dynamic map rendering.